A startup founder wants a signature-ready board approval for an equity grant by tonight. He isn't a lawyer and hasn't spoken to one yet. How far can he get?

He can get partway. The `/written-consent` skill in the corporate-legal plugin of Anthropic's claude-for-legal repository has a gate at Step 4.5 for users whose Role is set to Non-lawyer. It asks whether an attorney has reviewed the consent, and it instructs Claude: "Do not produce the final signatory-ready draft past this gate without an explicit yes." The gate exists because an executed consent binds the entity and becomes a corporate record.

Three kinds of work remain allowed without that yes: research, format extraction, and a document marked DRAFT for attorney review. The founder can therefore obtain a marked draft to hand to counsel, while the version for directors to sign waits until he explicitly confirms the review.